Why would a Claude API request that adds only a short tool result, such as "20°C, sunny", carry many input tokens? Part of the answer is reasoning from earlier in the same assistant turn. Returning a tool result continues the turn, and the assistant message goes back whole, reasoning included. Claude typically does most of its reasoning on the first request after user input. On every model, those earlier thinking blocks stay in context and are billed as input when later requests of the turn are served, so cost estimates for agents should count them.